In a language-tutoring app, a developer counts backup-model replies by searching `content` for a `fallback` block, the marker of a handover between models. His count looks low in long conversations, where later turns name a different model yet show no such block.

The cause is sticky routing, part of the server-side fallback beta on the Claude API (header `server-side-fallback-2026-07-01`). Once a fallback model has answered, later requests in that conversation that set `fallbacks` go directly to it. A turn served this way has no `fallback` block. Its `usage.iterations` list includes a `fallback_message` entry and has no entry for the requested model.

A missing block therefore says nothing certain about who answered. The fix is to count turns whose `usage.iterations` contains `fallback_message`, which covers both fresh handovers and sticky turns, and to read the top-level `model` for the name.